On a shared build machine, Dmitri set up a warning for recursive deletes by copying the one command he had seen go wrong. A week later a delete aimed at a different folder passed with no message.

He was using the hookify plugin from anthropics/claude-plugins-official, where a rule shows its message only when its regex pattern matches. The writing-hookify-rules skill lists his mistake among the common pitfalls: a pattern that is too specific.

```yaml
pattern: rm -rf /tmp  # Only matches exact path
```

Because the path is part of the pattern, deletes elsewhere do not match. The skill recommends this instead:

```yaml
pattern: rm\s+-rf
```

With the path removed, the rule no longer depends on the target folder. The `\s+` stands for one or more whitespace characters, so both "rm -rf" and the same command typed with two spaces are matched.